Missing thinking blocks, a redacted MCP server token, or a placeholder where an image or document was sent are all expected when you review a Safety Case message in Enterprise Frontier Safeguards (beta). Anthropic provides a readable JSON copy of the prompt and Claude's response, and that copy is not exact. To find it, open the Safety Case file, which asks your team to investigate the messages, and follow the location in `object_key`. This per-message copy is called a Transcript.